To ship production-grade agents sooner, Anthropic suggests integrating Claude into an app, and its solutions page for AI agents assigns different jobs to two tools. A developer who needs to build the agents and workflows themselves uses Anthropic's API. When the task is trying out a prompt and improving it, the tool named is the Workbench.